Claude Fable 5.2 and Claude Mythos 5.2 appear in the Resumable Messages model list for Amazon Bedrock (bedrock-runtime), where the feature works through InvokeModel only, but not in the list for Amazon Bedrock. Claude Mythos 5 is the reverse case: Amazon Bedrock lists it and bedrock-runtime doesn't. Resumable Messages are the Messages API beta that lets a long response pause and finish in a later request. Claude Opus 5.6 and Claude Sonnet 5.6 are missing from both lists, and AWS GovCloud is excluded from both offerings.